Project tags pair a tag key, such as `cost_code`, with a value, such as `CC-4410`, on a claude.ai project. You can set them in claude.ai or through the Admin API. In the Usage and Cost Analytics API's beta reports for Claude Enterprise organizations, usage is attributed to whichever value the project had when that usage occurred. Adding a tag to an existing project therefore leaves the project's earlier usage outside the new value.